# Worked example: a lawyer's path through the `ai-governance-legal` plugin

Suppose an in-house lawyer installs `ai-governance-legal`, one of the plugins in Anthropic's Claude for Legal repository, and is asked about a proposed AI tool from a vendor.

She begins with `/ai-governance-legal:cold-start-interview`, because the cold-start interview comes first in any Claude for Legal plugin. It asks how her practice works, reads her seed documents, and writes the practice profile on which all the other skills draw.

Next she runs `/ai-governance-legal:use-case-triage`, which classifies the use case as approved, conditional, or no. For a fuller look, `/ai-governance-legal:aia-generation` runs an AI impact assessment in house format.

The vendor's contract goes to `/ai-governance-legal:vendor-ai-review`, which checks vendor AI terms against governance positions. As a contract-touching skill, it is authored for the Claude for Word sidebar and returns tracked changes. She accepts or rejects each one as she would a colleague's markup; per the README, the document's numbering, defined terms, cross-references and styles are preserved.

For an EU AI Act inventory, the command is `/ai-governance-legal:ai-inventory`, which tracks each system's role and risk tier.

Policy work uses three further commands. If no AI usage policy exists yet, `/ai-governance-legal:policy-starter` drafts one for the firm from published model policies, adapted to her practice profile. `/ai-governance-legal:policy-monitor` keeps the AI policy current with practice. When a new AI regulation appears, `/ai-governance-legal:reg-gap-analysis` diffs it against her governance posture. She manages practice-level matter workspaces with `/ai-governance-legal:matter-workspace`.

Each result is a draft for attorney review, and she remains responsible for the legal positions taken in her work product.